Sabitha Das has the ID of a test skill she created last week and an Anthropic API key in her shell. She doesn't want to write a program for a one-off cleanup; a single terminal command would do.

The Claude API's Delete Skill endpoint, listed in the beta reference, can be called directly with curl against `api.anthropic.com`. With `SKILL_ID` and `ANTHROPIC_API_KEY` set as environment variables, she runs:

```bash
curl https://api.anthropic.com/v1/skills/$SKILL_ID \
    -X DELETE \
    -H 'anthropic-version: 2026-10-21' \
    -H "Authorization: Bearer $ANTHROPIC_API_KEY"
```

The `-X DELETE` flag sets the HTTP method, the skill's ID completes the path `/v1/skills/{skill_id}`, and the key travels as a bearer token in the `Authorization` header. A 200 response contains a JSON object whose `type` is `skill_deleted`.